At a design agency, the IT administrator was asked to keep Anthropic's training crawler off all company web properties. She edited one file on the main site and considered the job finished, although the blog and the help pages live on their own subdomains.

Blocking an Anthropic bot from an entire website takes a rule in robots.txt, the crawler-instructions file, placed in the site's top-level directory. For ClaudeBot, which collects content that could contribute to model training, the rule reads:

```
User-agent: ClaudeBot
Disallow: /
```

The step she missed is that this must be done for every subdomain the owner wishes to opt out. She needs to add the same two lines to robots.txt for the blog subdomain and for the help subdomain. Anthropic's other bots, Claude-User and Claude-SearchBot, are blocked in the same way under their own names.